Mantle is not an option for Claude Opus 5.6 or Claude Sonnet 5.6 on Amazon Bedrock unless Anthropic's docs add it. As things stand, Bedrock offers both models on the `bedrock-runtime` endpoint alone, the same arrangement that applies to Claude Fable 5.2 and Claude Mythos 5.2. The page that documents `bedrock-runtime` shows which features the endpoint lacks, so check it before using a feature with either 5.6 model on Bedrock.